**Q: What is the MCP Core Primitives WG actually working on right now? Short version, please.**

Tool results. The Model Context Protocol's Core Primitives Working Group currently focuses on three problems with what an MCP tool call returns:

1. **Shape**: the result contract mixes format and audience across `content`, `structuredContent`, `outputSchema`, and audience annotations.
2. **Stability**: clients have no guarantee that a tool's result type stays the same across calls, across time, or across clients.
3. **Audience**: a result's format is encoded, but its destination (the model, programmatic code, an MCP App view, or the user) is left open.

Each of the three is also an active work item in the group's charter.